**Four things a workshop agent's README covers**

A reader picking up an agent in anthropics/agent-sdk-workshop needs to know the situation it handles, the command that starts it, the experiments worth trying, and the case where the obvious move is wrong. The repository's agent README template gives each need its own heading below the title and description. The situation goes under "The scenario", the command under "How to run", the experiments under "What to tinker with", and the tricky case under "The edge case to watch".